# How to report a tool failure to Claude in the Anthropic Python SDK

In the Anthropic Python SDK, the `@beta_tool` decorator turns a Python function into a tool, and `client.beta.messages.tool_runner()` can call such tools automatically. When a tool cannot do its job, it reports the failure to the model by raising `ToolError`. These steps build a screenshot tool with two kinds of failure.

**1. Import the class.** `ToolError` comes from `anthropic.lib.tools`, while `beta_tool` comes from the top-level `anthropic` package.

**2. Use a string for simple failures.** A URL that fails validation needs only a sentence, so the tool passes an f-string naming the bad value.

**3. Use content blocks when a picture explains more.** A content block is a dictionary with a `type`, such as `text` or `image`. `ToolError` accepts a list of them, which a plain Python exception cannot carry, so the error response can hold an image or other structured content.

```python
from anthropic import beta_tool
from anthropic.lib.tools import ToolError

@beta_tool
def take_screenshot(url: str) -> str:
    """Take a screenshot of a URL."""
    if not is_valid_url(url):
        raise ToolError(f"Invalid URL: {url}")
    result = capture(url)
    if result.error:
        raise ToolError([
            {"type": "text", "text": f"Failed to load page: {result.error}"},
            {"type": "image", "source": {"type": "base64", "data": result.screenshot, "media_type": "image/png"}},
        ])
    return result.data
```

Here `is_valid_url` and `capture` stand for your own helpers. The second `raise` pairs a text block describing the load failure with a base64-encoded PNG, so the model receives a view of what went wrong.

**4. Know where images are dropped.** The image reaches the model in this example because the tool is a `@beta_tool` function. When a `ToolError` comes from the SDK's browser toolset or computer toolset, only its text blocks are sent.